`/matter-intake`, a skill in the litigation-legal plugin of Anthropic's claude-for-legal repository, begins by loading the practice profile at `~/.claude/plugins/config/claude-for-legal/litigation-legal/CLAUDE.md`. From that file it takes risk calibration (triage thresholds, materiality, settlement ladder), landscape (conflicts method, outside counsel bench) and stakeholders. It also reads `matters/_log.yaml`, the plugin's structured log of matters, to confirm that the slug (the short identifier generated from the new matter's name) is unique.